# Advice Column: A Fast Claude Model for a Menu-Reading Travel App

*"My app lets travelers photograph a restaurant menu in another language, extracts the dishes, and looks up each one through a tool. Users are standing at the counter, so replies must be quick. Which Claude model should I use?"*

Your feature list rules nothing out. Each current Claude model accepts images as well as text, answers in text, works across languages and supports tool use. Speed and price are what narrow the field.

Two models in the current lineup sit at the quick end. Claude Haiku 5.5 is rated Fastest and is aimed at high-volume, latency-sensitive jobs such as classification, extraction and routing, which describes pulling dish names off a photo. Claude Sonnet 5.6 is rated Fast and offers the best combination of speed and intelligence. Claude Opus 5.6 and Claude Fable 5.2 are both Moderate. These labels compare the models with one another; the actual wait depends on prompt length, output length and thinking effort.

Effort is therefore worth a look. This Claude API parameter steers how much the model thinks. Leave it unset and Haiku 5.5, Sonnet 5.6 and Opus 5.6 run at `medium`, while Fable 5.2 runs at `high`. To use a different level, set it in the request yourself.

Base prices per million tokens climb as follows:

| Model | Input | Output |
| :-- | :-- | :-- |
| Claude Haiku 5.5 | From $0.10 | From $0.50 |
| Claude Sonnet 5.6 | $2 | $10 |
| Claude Opus 5.6 | $4 | $20 |
| Claude Fable 5.2 | $8 | $40 |

Requests sent through the Batch API cost half of these amounts, so price that route separately for any bulk job, such as reprocessing a library of stored menus.